A bookstore chain prototyped its recommendation helper in TypeScript and is porting it to C# for the tills and Java for the back office. The small wrapper around each Claude request hands the request onward with one argument, and the porting developer wants to know whether that carries over.

The wrapper is Anthropic SDK middleware, and the hand-off is its call to the next handler. C# and Java each need a second argument there, while the other SDKs pass only the request:

| SDK | Forwarding call |
|---|---|
| C# | `next(request, cancellationToken)` |
| Java | `nextClient.execute(request, requestOptions)` |
| TypeScript | `next(request)` |
| Python | `call_next(request)` |
| Go | `next(req)` |
| PHP | `$next($request)` |
| Ruby | `call_next.call(request)` |
| Rust | `next.run(request)` |

The till code adds `cancellationToken`, and the back-office code adds `requestOptions`. In every language, return that call's response or a replacement.